**Depending on `Anthropic` from my own library**

*I publish a NuGet library that wraps Claude calls. I planned to allow any `Anthropic` release within one major, since SemVer promises those are compatible. Sound reasoning?*

Mostly, but the promise is softer than you assume. Strict SemVer reserves backward-incompatible changes for major versions. The Anthropic C# SDK "generally" follows SemVer conventions, and certain backward-incompatible changes may be released as minor versions of the `Anthropic` package.

Two kinds qualify: changes to library internals that are technically public but not intended or documented for external use, and changes not expected to impact the vast majority of users in practice. If you accept every minor release in a major, your wrapper is exposed to both, so run its tests against new minors as they appear.